**Which message constants moved in Claude Ruby SDK v2?**

*Doing a find-and-replace pass for the upgrade. Which constants nested under `MessageParam` should I hunt for, and is `Role` among them?*

Leave the `Role` enum modules alone, since they remain in Ruby SDK v2 (Claude API version `2026-10-21`). Three constants were removed:

| Removed | Replacement | For a system message |
| --- | --- | --- |
| `MessageParam::Content` | `MessageContentParam` | `SystemMessageParam::Content` |
| `BetaMessageParam::Content` | `BetaMessageContentParam` | `BetaSystemMessageParam::Content` |
| `BetaMessageParam::ClearAt` | | `BetaSystemMessageParam::ClearAt` |

Names beginning with `Beta` are found under `Anthropic::Beta`, and the rest are under `Anthropic`. The `Content` replacement depends on the role, so check each use before replacing it.